**Public datasets disappear after a fence goes up**

Ravi, an analyst at a city planning office, used to ask Claude in Slack to query BigQuery public datasets. After his administrator confined Claude to the office's own Google Cloud projects, those queries lost access.

The administrator had bound a Principal Access Boundary policy, which lists the organization, folders, or projects an identity may reach, to Claude Tag's Google Cloud identity. Such a policy has two limits to check before creating it:

* **Public resources**: the identity loses access to Google-owned public resources, BigQuery public datasets among them, unless you make it eligible for resources in the Google-owned organization. That eligibility is the fix for Ravi.
* **Covered permissions**: Google Cloud blocks only the permissions it lists for the policy's enforcement version, so the identity can still use an unlisted permission outside your organization.